**Pre-connection forms in a Claude connector**

A pre-connection form is anything your connector asks people to fill in inside Claude before it connects: a region picker, a field for a server URL, or another required field. Such a form has two effects on sign-up from your connector (beta). Claude displays no **Continue with Claude** dialog box, and in the Claude Console the connector can be missing or have no test button.